**Q: Do I need Claude Max to get the life sciences plugins and Claude Code?**

No. Anthropic's Claude for Life Science Teams page lists both under the Claude Pro plan. Pro includes life sciences plugins and skills, file creation (docs, slides, spreadsheets and PDFs), access to research, access to Claude Code, and life sciences guides and docs. Max includes everything in Pro and adds 5x Pro usage every 5 hours and every week, higher output limits for all tasks, and early access to advanced Claude features. Usage limits apply, and prices and plans are subject to change at Anthropic's discretion.